**The `.claude-plugin/` directory holds only `plugin.json`**

In a Claude Code plugin, `.claude-plugin/` is the place for `plugin.json` and nothing else. Skills load from `skills/` at the plugin root, and commands load from `commands/` at the plugin root. Claude Code doesn't scan a `skills/` directory nested inside `.claude-plugin/`, so such a plugin shows under **Installed** with no errors while typing `/` offers none of its skills. Move the directories up to the plugin root and run `/reload-plugins`. The plugin's details pane in `/plugin` then lists the skills.